**Worked example: reviewing a Plugin's installation settings and removing one**

Suppose an organization owns a Plugin that has two installation settings. The first to be created was for the whole organization, and a second was created later for one RBAC Group. Installation settings say which members a Plugin is for, and the Claude API's beta endpoints under `/v1/organizations/plugins/{plugin_id}/installation_settings` list, set and remove them. The task is to see what exists and then remove the group's setting.

**Step 1: list the settings.** Call List Plugin Installation Settings for the Plugin.

```
GET /v1/organizations/plugins/{plugin_id}/installation_settings
```

This endpoint orders an organization-owned Plugin's settings with the most recently created first. In this example the RBAC Group's setting was created later, so it comes ahead of the organization-wide setting.

**Step 2: remove the group's setting.** Call Remove Plugin Installation Setting, which uses `DELETE` and a path that ends in `{target}`.

```
DELETE /v1/organizations/plugins/{plugin_id}/installation_settings/{target}
```

The endpoint removes an organization-owned Plugin's own installation setting, and it does so for one RBAC Group or for the whole organization. Here the call is made for the group. Had the task been to remove the organization-wide setting, the same method and the same path pattern would have served.

**Step 3: list again.** Repeating the `GET` request from step 1 shows the Plugin's installation settings after the removal, again with the most recently created first.

Two of the three Installation Settings operations appear in this example. The third one sets a setting, and this task has no need for it.